AWS CloudTrail Event history is where you can see Anthropic assuming your IAM roles when you use customer-owned storage on Amazon S3 with Enterprise Frontier Safeguards (EFS), which is in beta. CloudTrail records a call in your own AWS account each time Anthropic assumes one of those roles. Event history displays one AWS region at a time, so select `us-east-2` to find the records. It keeps them for 90 days, and you don't have to set anything up.